Every pass through an LLM-driven cycle of discovery, verification, triage and fixing is meant to leave the code harder to attack and the following scan better informed. That carry-over happens at the final stage. Beyond repairing the vulnerabilities, it uses verified findings to revise the threat model, adjusting trust boundaries or noting components that deserve closer scrutiny, and passes earlier findings along as context for the next scan. Anthropic's May 2026 guide "Using LLMs to secure source code" calls this loop-closing stage patching.